**Naming a TypeScript MCP server**

A server for GitHub would be called `github-mcp-server`, and one for Jira `jira-mcp-server`, under the convention in the SDK v2 guide of Anthropic's mcp-builder skill for MCP (Model Context Protocol) servers. Version numbers stay out of the name, letters are lowercase and words are joined by hyphens. The package and the server itself both carry that name, whose general form is `{service}-mcp-server`.